# How to let an MCP tool look up a record by ID or by name

Many APIs let a caller find a record with either of two keys. In the Model Context Protocol (MCP), a tool declares its arguments in `inputSchema`, and proposal SEP-2106 (created 2026-01-06, status Final) makes this either-or pattern expressible there.

**Step 1: Declare the object type.** Begin with `"type": "object"`. SEP-2106 leaves this requirement in place because the arguments of a tool are always an object. What it adds is permission to put any other JSON Schema properties next to it.

**Step 2: Describe each alternative.** Write one subschema that requires a string `id` and a second that requires a string `name`.

**Step 3: Combine them with `oneOf`.**

```json
{
  "type": "object",
  "oneOf": [
    { "properties": { "id": { "type": "string" } }, "required": ["id"] },
    { "properties": { "name": { "type": "string" } }, "required": ["name"] }
  ]
}
```

This schema was not permitted before the proposal. At that time `inputSchema` could contain only `type`, `properties` and `required`, which shut out `oneOf` along with `anyOf` and `allOf`. The schema for a tool's output, `outputSchema`, was under a matching limit: `type: "object"` with nothing but `properties` and `required`.

**Step 4: Use other keywords where the arguments call for them.** Besides `oneOf`, the proposal enables the composition keywords `anyOf`, `allOf` and `not`, conditional schemas written with `if`/`then`/`else`, the reference keywords `$ref` and `$defs`, and every other valid JSON Schema 2020-12 keyword.

**Step 5: Check the current rules.** SEP-2106 does not track protocol changes made after it was finalized, so confirm the requirements in the current MCP specification and its changelog.